Months ago, a freelancer added an API key and a custom endpoint address to her shell profile for a side project and forgot about them. Today she is about to restart the containers behind a client's bicycle-repair booking agent from a freshly opened terminal.

Those leftover variables matter on a Docker Compose stack for self-hosted Claude Managed Agents. If they are set in the terminal, Compose passes their values to the server, and the server uses them for model calls. Her client's agent would call the model with the side project's settings.

Clear them in the terminal where Compose commands will run, before running any:

```bash
unset ANTHROPIC_BASE_URL ANTHROPIC_API_KEY ANTHROPIC_AUTH_TOKEN
```

This is part of preparing the terminal for tasks such as turning on the Files API (preview), which recreates the server. Since her profile sets the values each time, every new Compose terminal needs the command again.